`context-management-2025-06-27` is the Claude API beta for the two context-editing types that the Anthropic Go SDK offers besides compaction: `BetaClearToolUses20250919EditParam` and `BetaClearThinking20251015EditParam`. A request to `client.Beta.Messages.New` that uses either edit lists this name in `Betas` on `anthropic.BetaMessageNewParams`. The compaction beta, `compact-2026-01-12`, is the wrong value for these two edits.

```go
Betas: []anthropic.AnthropicBeta{"context-management-2025-06-27"},
```